**Q: Where does industry analysis go in the initiating-coverage report, and what's in it?**

Pages 26-31. The equity research report template of the initiating-coverage skill, which Anthropic publishes in the equity-research plugin of its anthropics/financial-services repository, assigns those pages to an Industry Overview. The overview has four parts, in this order: Industry Definition & Market Size, Competitive Landscape, Total Addressable Market, and Industry Dynamics. A reader therefore moves from what the industry is and how large it is, to the competitors, to the market the company could address, and finally to the forces and trends acting on the industry.